**Q: I've read plenty of developability tables. Were the binder-gauntlet descriptors ever fitted to wet-lab expression or solubility data, and could we do that ourselves?**

They were not. The binder-gauntlet back-tests, in Anthropic's `anthropics/life-sciences` repository, include no calibration of any descriptor against measured expression or solubility, and no reference protein was assayed for the page. Doing it yourself is possible in principle: the page notes that public datasets of laboratory-tested de novo designs exist, naming Proteinbase as one, and that a customer with the right to use such a dataset could compute the calibration. It tells readers to check the dataset's terms for their use first, and it reproduces none of those datasets.